**Linking two Linear issues**

Marking a blocking, duplicate, related or similar link between Linear issues requires naming both issues and the kind of link. One issue goes in `issueId`, the other in `relatedIssueId`, and `type` is set to `blocks`, `duplicate`, `related` or `similar`. The linear-api skill in claude-tag-plugins documents that these three fields form the `input` of the Linear GraphQL mutation `issueRelationCreate`.

```graphql
issueRelationCreate(input: {issueId, relatedIssueId, type})
```